**My diagnostic report says `behavesAs dropped: not an accepted value`. I entered `sonnet`, which works in `deniedModels`. What's wrong?**

The two keys accept different values. In Claude Desktop on third-party (3P), `deniedModels`, which turns models off, takes family names such as `sonnet`. `behavesAs`, which names the Claude model behind an unrecognized ID on an `inferenceModels` entry, needs a full model ID. That message, found under `Parse errors` in the report's `managed-config.txt`, means that your value isn't a model ID. Replace the family name with a full ID such as `claude-sonnet-5`:

```json
{
  "inferenceModels": [
    { "name": "acme-claude-sonnet", "behavesAs": "claude-sonnet-5" }
  ]
}
```